# Choosing a form-filling path in the pdf skill of anthropics/skills

A skill is a folder of instructions, scripts and resources that Claude loads for a specialized task. The pdf skill in Anthropic's anthropics/skills GitHub repository includes a file, FORMS.md, that covers filling out PDF forms. It opens with a warning: "CRITICAL: You MUST complete these steps in order. Do not skip ahead to writing code." Two decisions determine which steps apply.

**Decision 1: Does the PDF have fillable form fields?**

Claude is told to answer this first, by running a script from the directory that holds FORMS.md:

```
python scripts/check_fillable_fields.py <file.pdf>
```

- If fillable fields exist, Claude follows the "Fillable fields" instructions. It extracts the field information with `extract_form_field_info.py`, renders the pages as PNGs with `convert_pdf_to_images.py` and studies them to work out what each field is for, writes the values into `field_values.json`, and produces the finished document with `fill_fillable_fields.py`.
- If they do not, Claude follows the "Non-fillable fields" instructions and fills the form by adding text annotations. The skill has it try coordinates taken from the PDF's structure first, because those are more accurate, and fall back to visual estimation if needed.

**Decision 2 (non-fillable PDFs only): What did structure extraction find?**

Structure extraction writes its results to `form_structure.json`, and the contents of that file settle the second choice.

- Meaningful labels, meaning text elements that correspond to form fields, lead to "Approach A: Structure-Based Coordinates", which the skill marks as preferred.
- A scanned or image-based PDF with few or no labels leads to "Approach B: Visual Estimation".